Where should the "Allow?" prompt go in a desktop tool for film archivists? Its C# agent renames batches of scanned reels, and the developer knows some actions will wait for a human decision.

With Managed Agents (beta) and the `auto` permission policy, `BetaManagedAgentsAutoPolicy`, a tool call can pause for approval. The answer is sent from the loop that reads the session's streamed events. Open the stream through `WithRawResponse` before sending a message, since a stream delivers only later events, and reply with a confirmation event:

```csharp
var events = client.Beta.Sessions.Events;
Task Send(BetaManagedAgentsEventParams e) => events.Send(session.ID, new() { Events = [e] });
Task Confirm(string id, bool allowed) =>
    Send(new BetaManagedAgentsUserToolConfirmationEventParams { ToolUseID = id, Result = allowed ? "allow" : "deny" });

using var stream = await events.WithRawResponse.StreamStreaming(session.ID);
```

Inside `await foreach (var e in stream.Enumerate())`, the app asks a person or applies its own rule. Deny when nobody is watching, and never allow every paused call.